**`prompts/list` (`ListPromptsRequest`) in MCP 2026-07-28**

`prompts/list` is sent by a client to request a list of the prompts and prompt templates that a server has, in Model Context Protocol (MCP) version 2026-07-28. Its schema type, `ListPromptsRequest`, is a paginated request: `jsonrpc`, `id` and `params` are inherited from `PaginatedRequest`, and `method` is fixed to `"prompts/list"`. The `params` object is required and has the type `PaginatedRequestParams`.

```ts
interface ListPromptsRequest {
  jsonrpc: "2.0";
  id: RequestId;
  params: PaginatedRequestParams;
  method: "prompts/list";
}
```